**Bringing Claude Desktop onto a Claude apps gateway**

Connecting Claude Desktop to an organization's Claude apps gateway takes a change on each side. On the gateway, the administrator opts users in by giving their policy a `desktop` key. On the client, Claude Desktop needs an address formed from the gateway's `listen.public_url` value followed by `/user/bootstrap`:

```text
<listen.public_url>/user/bootstrap
```

That address is set in Claude Desktop's own managed configuration, separate from Claude Code's `managed-settings.json`, under the key `bootstrapUrl`.